**I can recite facts and holdings fine, but the "does this rule make sense" questions trip me up. Does the claude-for-legal cold-call tool suggest anything for that?**

It points you to the dissent. Questions like that fall in the policy/theory category of the `cold-call-prep` skill, which belongs to the Law Student plugin in Anthropic's claude-for-legal repository. The skill's post-drill summary has a "Before class tomorrow" list, and that list includes a conditional line for a student who was shaky on policy or theory: "read the dissent again — that's usually where policy questions come from". The reason given is the skill's own claim, and it says "usually" rather than always. In this summary, "shaky" describes questions where you guessed or hedged.